Whenever a technology has offered an edge in research and productivity, the financial industry has historically adopted it fast, across trading, underwriting, lending, and advising. That is Anthropic's view in its guide "Claude for the financial industry," which says the technology filling this role today is the kind of system that acts on the work instead of only answering questions about it. The guide's name for such systems is agentic AI.